# How to Move Inputs into the Final Report Without Copy and Paste

In Task 5 of the initiating-coverage skill (equity-research plugin, anthropics/financial-services repository), Claude assembles an equity research report from the output of four earlier tasks. The skill forbids manual copy and paste and assigns a tool to each file, on the stated grounds that the approach is efficient, reproducible and keeps data flowing correctly from source files to the final report.

1. **Read the markdown files.** Open `[Company]_Research_Document_[Date].md` (Task 1 research) and `[Company]_Valuation_Analysis_[Date].md` (Task 3 valuation) with the Read tool.
2. **Read the model.** Use the XLSX skill on `[Company]_Financial_Model_[Date].xlsx`, the Task 2 workbook that also contains Task 3's tabs.
3. **Reuse the research text.** The Company 101 pages (6-17) come from Task 1 almost verbatim, with formatting changes only. Fresh writing is reserved for financial analysis, projections and scenarios. The checklist labels this reuse critical.
4. **Convert the formatting.** No markdown syntax such as #, ## or ** may remain visible. Use a professional font (Calibri, Arial or similar), add headers and footers with page numbers, separate major sections with section breaks, and set charts and tables inline with the text.
5. **Insert charts and save.** With the DOCX skill, place the Task 4 images from `task4_charts/chart_XX.png` and save the result as `[Company]_Initiation_Report_[Date].docx`.
6. **Verify against the inputs.** All numbers must match the financial model exactly, revenue must agree across tables and text, and the price target must match the valuation analysis. Growth rates have to be calculated correctly, and percentages must sum to 100% where applicable. Confirm that each figure and table has a source line, then test 5-10 random hyperlinks.